**The two-pass apply for Claude apps gateway on AWS**

The two-pass apply is the deployment sequence of the Claude apps gateway AWS Terraform module in anthropics/claude-code. The module creates the ECR repository but does not build or push the gateway image. After `terraform init`, a targeted apply creates only the repository, and the `-target` warning it prints is expected. The operator then builds and pushes the image, and finishes with a full apply.

```bash
terraform init
terraform apply -target=aws_ecr_repository.repo
# build and push the image
terraform apply
```